**Q: Zoom Phone texts: which APIs do `phone_sms:read` and `phone_sms:read:admin` each cover?**

Both classic OAuth scopes list an identical set of six APIs in the `classic-scopes.md` reference of the Zoom plugin (Anthropic's `knowledge-work-plugins` repository):

- Get SMS by message ID
- Get user's SMS sessions
- Get account's SMS sessions
- Get SMS session details
- List user's SMS sessions in descending order
- Sync SMS by session ID

The difference lies in the descriptions. `phone_sms:read` is "View your Zoom Phone SMS information", and `phone_sms:read:admin` is "View all users' Zoom Phone SMS information". The non-admin scope's list includes Get account's SMS sessions too.